**Design note: a scheduled cache warmer for bursty traffic**

*Context.* An interactive assistant on the Claude API has a large shared system prompt and sees bursts of use separated by long idle gaps. To keep the first reply of each burst fast, a scheduler sends pre-warm requests, which are calls with `max_tokens: 0` that write the prompt cache and return no content.

*Interval.* Pre-warmed entries get no special lifetime. The cache TTL (time to live) governs them as usual, which leaves two options. With the default cache, the scheduler has to fire at least once every 5 minutes. With `ttl: "1h"`, the entry uses the 1-hour TTL and the scheduler can run less often. If real requests ever arrive more often than every 5 minutes, they keep the cache warm themselves and the interval job is unnecessary.

*Transport.* We considered submitting warm calls through Message Batches. That route is closed: a batch request containing `max_tokens: 0` fails with `invalid_request_error`. The warmer sends standalone requests.

*Request shape.* The same error appears when `max_tokens: 0` is sent with `stream: true`, `thinking.type: "enabled"`, `output_config.format`, or a `tool_choice` of `{"type":"any"}` or `{"type":"tool"}`. The warmer's request builder excludes all of these.

*Open risk.* One route in the service uses extended thinking, enabled through `thinking.type: "enabled"`. That setting is accepted on Claude Mythos Preview and on Claude 4.6 and earlier models, and nowhere else. Whether warming benefits this route depends on where the model renders its thinking configuration, a detail not published per model. We will log `cache_read_input_tokens` from the first real request after a warm call and keep warming that route only if the value shows a hit.